**Q: Looking over Grasp for Claude, I got the impression every tool works on tables. Is there really nothing for looking up a company or a person?**

That impression is mistaken. Five tools in the Grasp connector for private-market research serve other purposes. For lookups, `grasp_get_company` covers companies and `grasp_search_contacts` covers contacts, in line with the Claude marketplace listing's statement that Grasp can "pull company profiles or decision-maker contacts." Two tools deal with jobs: `grasp_check_job_status` checks a job's status and `grasp_cancel_job` cancels one. The fifth, `grasp_read_docs`, is for reading documentation. Table tools do make up the majority, accounting for eleven of the sixteen tools that Grasp lists.